**Q: What's the difference between commands and agents in the Legal Builder Hub plugin?**

They differ in what starts them. The Legal Builder Hub, the plugin in Anthropic's claude-for-legal GitHub repository for finding and installing community legal skills, divides its work into two kinds. Interactive commands, such as `/legal-builder-hub:registry-browser [query]` or `/legal-builder-hub:skill-installer [skill]`, run only when you invoke them, which suits the time you spend working a matter. Scheduled agents run on a schedule without being invoked, and their job is to catch what changes while you aren't looking. The plugin's README lists one scheduled agent, registry-sync, which checks the registries that the hub watches for new and updated skills.